**I'm a developer adding Claude to our product. Do I have to commit to the nine-hour API course, or is there something shorter?**

There is a shorter option on Claude Academy. "Claude Platform 101" has you build on the Claude Platform starting from your first API call, so Claude can become part of your product. It takes 1.5 hours, with 13 lessons and 1 quiz. The nine-hour course you saw is "Building with the Claude API", with 67 lessons and 8 quizzes. It covers the full spectrum of working with Anthropic models through the Claude API: prompting, tool use, RAG, agents, MCP and production patterns. Pick it when you need those broader topics.